**Architecture decision record: caching for a price-comparison agent**

**Status:** accepted.

**Setting.** The agent visits shop pages through the Claude API browser use tool, records findings with the memory tool, and occasionally calls one of many retailer-specific custom tools. Conversations are long, so prompt caching matters. The cached prefix is ordered `tools`, `system`, `messages`, and invalidating one level also invalidates the later ones.

**Decision 1: breakpoint on the toolset entry.** We place `cache_control: {"type": "ephemeral"}` on the browser use toolset entry. Placing it in a member's `configs` entry was ruled out because it is not accepted there. The members load together as one definition, and the breakpoint falls after it. Should we adopt computer use later, its toolset entry takes the marker the same way.

**Decision 2: consistent image presence.** Screenshots influence the messages level of the cache, and switching images between present and absent invalidates it. The request builder will not flip between the two states from one turn to the next.

**Decision 3: retailer tools through tool search.** Editing the `tools` array per shop was rejected, since modifying tool definitions invalidates the entire cache. We defer the retailer tools with `defer_loading` and rely on the tool search tool, whose purpose is on-demand loading that keeps the cache intact. Each discovered tool is appended to the conversation history as a `tool_reference` block, with no change to the prefix.

**Decision 4: no caching work for memory.** The memory tool is a standard client tool without any special caching interaction, so we add no handling for it.

**Consequence.** A small always-loaded tool set stays cached across turns while retailer tools arrive as needed.